# How to rename an RBAC Group with curl (Claude API)

This procedure uses the Claude API's Update RBAC Group endpoint to give a role-based access control group a new name. It applies to Claude Enterprise organizations only, and to groups whose source type is not `"scim"`, the type of groups provisioned by an identity provider.

1. Store the group's ID in the shell variable `RBAC_GROUP_ID`. It fills the string path parameter `rbac_group_id` at the end of the URL.
2. Store your key in `ANTHROPIC_API_KEY`. The request sends it as a bearer token in the `Authorization` header.
3. Run the request with the new name in the JSON body:

```bash
curl https://api.anthropic.com/v1/organizations/rbac_groups/$RBAC_GROUP_ID \
    -H 'Content-Type: application/json' \
    -H 'anthropic-version: 2026-10-21' \
    -H "Authorization: Bearer $ANTHROPIC_API_KEY" \
    -d '{
          "name": "Engineering"
        }'
```

The `anthropic-version` header is an optional string on this endpoint, and the command above sets it to `2026-10-21`.

4. Read the result. The endpoint returns an `RBACGroup` object, and a 200 response looks like this:

```json
{
  "id": "rbac_group_012rppKaSVsmTo6NqRDXQXNF",
  "created_at": "2024-10-30T23:58:27.427722Z",
  "name": "Engineering",
  "role_ids": [
    "rbac_role_016J8xVtKpDq3Wy9ZmN2hR4s"
  ],
  "source_type": "direct",
  "type": "rbac_group",
  "updated_at": "2024-10-30T23:58:27.427722Z"
}
```

Check that `id` matches the group you meant to change and that `name` shows "Engineering". The remaining fields report the group's role IDs, its source type (`"direct"` here), its object type and two timestamps.